"Enterprise App Deployment (Account-Wide Install / Approval)" is a use-case guide inside the Zoom plugin, which lives at `partner-built/zoom-plugin` in Anthropic's knowledge-work-plugins GitHub repository. The plugin helps Claude plan, build and debug Zoom integrations. This particular guide deals with questions that come up with high frequency in forums: "How do I deploy an app to an entire company?", "How do I allow other users to use my app?" and "Why can only the admin use it?" Its file path is `partner-built/zoom-plugin/skills/general/use-cases/enterprise-app-deployment.md`.